Quick Reference is the opening part of the domain template in the data-context-extractor skill of Anthropic's Data Analyst plugin, and it has three subparts. Business Context gives 2-3 sentences on what the data domain covers and its key concepts. Entity Clarification spells out the meanings of ambiguous terms. Standard Filters holds a SQL `WHERE` clause that queries in the domain should always apply:

```sql
WHERE [STANDARD_FILTER_1]
  AND [STANDARD_FILTER_2]
```